**Inside an Anthropic SDK middleware function, how do I control which lines run before sending and which run after the reply? And what must it return?**

The dividing line is the call to the next handler, which forwards the request to the next middleware or, for the last middleware, sends it with the HTTP client. Code above that call runs on the way out. Code below it runs on the way back. The function then returns the response from that call, or a replacement for it. In Python:

```python
def logging_middleware(request: APIRequest, call_next: CallNext) -> APIResponse[Any]:
    print(f"-> {request.method} {request.url}")  # on the way out
    response = call_next(request)
    print(f"<- {response.status_code}")  # on the way back
    return response
```

One function covers both directions, and it runs again on each attempt, including the SDK's automatic retries.